Major and minor upgrades of the Anthropic Python SDK (`anthropic`) do different things. A new major version is the way to a new Claude API version, as 2.0.0 was for `2026-10-21`. A minor version is not that route, but it may still include backward-incompatible changes of three kinds: those affecting only static types, those to internals not intended or documented for external use, and those not expected to impact the vast majority of users.